**How `/code-review` runs in a terminal session**

`/code-review`, Claude Code's command for finding bugs in your branch's changes, runs as a background subagent when you use it in a terminal session. That subagent has a context window of its own, so the review doesn't fill your conversation, and you can keep working while it runs. Once the review completes, its findings arrive in your conversation, and you can ask Claude to fix them.